A portfolio manager running a dollar bond fund asks how much more, or less, swaps pay than government bonds of the same maturity, and whether that gap differs along the curve.

That gap is the swap spread, and the `/analyze-swap-curve` command computes it. The command is part of the LSEG Financial Analytics Plugin, a partner-built plugin in the anthropics/financial-services GitHub repository. After building the swap curve, it overlays the government curve by calling `interest_rate_curve` for the same currency, first to list and then to calculate. At each tenor (maturity) it applies this formula:

```
swap spread = swap rate minus government yield
```

The swap curve is priced at 2Y, 5Y, 7Y, 10Y, 20Y and 30Y. The manager sees the comparison in a swap curve table with government overlay, and swap spread trades are among the opportunities the command looks for.